**Q: How long do we get to answer a Safety Case? I had it in my head that it was a week of business days, counted from when we first open it.**

Plan for 7 calendar days, so weekends count. Noticing the Safety Case is also part of that window: when Anthropic sends your organization one, your team has those 7 days to spot it, investigate it, and respond.

The Safety Cases API helps you use that time well. It's in beta and is part of the Compliance API, and it lets software that you run handle three jobs over HTTP:

1. Find each new Safety Case.
2. Read the flagged messages that belong to it.
3. Send your team's response.

Check the API regularly for new Safety Cases so that you can respond promptly.